# Gift Pyramids in the Claude App: Seeing What a Campaign Goal Requires

A gift pyramid is the fundraiser's breakdown of a campaign goal into tiers, with the largest gift (the lead gift) at the top and progressively smaller, more numerous gifts beneath it. In the Claude app, a person types a goal such as a $2M capital campaign, and Claude draws that pyramid inline in the conversation as an interactive visual. The use suits the period before anyone has said yes to the campaign or committed to a feasibility study.

Claude fills in the tiers with standard campaign math. Roughly a third of the goal comes from the top one or two gifts, the rest tapers down through five or six tiers, and each level carries a prospect-to-gift ratio of 3-to-1 or 4-to-1. That ratio says how many qualified prospects stand behind every gift that closes.

Three numbers appear on each tier:

- the gift range,
- the count of gifts the campaign needs at that level,
- the count of qualified prospects those gifts realistically take.

A slider sits above the pyramid. Dragging it changes the campaign goal, and every tier rebuilds to match.

The third number is the one a spreadsheet pyramid tends to hide. Filling in tiers is easy, but closing three gifts at the $100K level means having nine to twelve qualified prospects at that level, and most mid-size organizations have four or five. The distance between those two figures is the actual feasibility question, and Claude's pyramid keeps it visible tier by tier. The ratios are sector rules of thumb, so an individual organization's close rate may differ from them.